An overnight job for a used-bookstore marketplace writes blurbs batch by batch with a Python SDK script. The wrapper loads the `ant` CLI credential into the environment once at the top. Early batches succeed and later ones fail authentication.

The OAuth token from `ant auth print-credentials` is short-lived, and it is not auto-refreshed when passed via an environment variable such as `ANTHROPIC_AUTH_TOKEN`. A long-running script must re-run the command before the token expires. `print-credentials` itself refreshes the token if needed, so moving it inside the loop gives each batch a current one:

```sh
unset ANTHROPIC_API_KEY
for batch in batches/*; do
  set -a; eval "$(ant auth print-credentials --env)"; set +a
  python my_script.py "$batch"
done
```

`set -a` exports the bare `KEY=value` lines to the child process. `ANTHROPIC_API_KEY` is unset first because it would win over the token.